**Q: If I give the Anthropic Java SDK a class called `GetWeather` as a Claude tool, what name does the tool get, and are there rules about how the class is declared?**

The tool is named `get_weather`. The SDK can derive a tool automatically from an arbitrary Java class: the class name converted to snake case becomes the tool name, and the fields define the tool's parameters.

```java
@JsonClassDescription("Get the weather in a given location")
static class GetWeather {

    @JsonPropertyDescription("The city and state, e.g. San Francisco, CA")
    public String location;
}
```

One rule applies to the declaration: the class must be top-level or a `static` nested class. The SDK deserializes tool inputs into your class instances with Jackson Databind (`com.fasterxml.jackson.databind`), and that library cannot instantiate non-static inner classes.